To be sure of receiving every rate limit entry from the Claude Rate Limits API, keep requesting while the response supplies a cursor, sending it back each time with unchanged filters such as `group_type`. A cursor shows up when your page size, a number from 1 to 1,000, truncates the list. Leave the page size out and all remaining entries arrive at once, with `null` in place of a cursor. On both the workspace and organization list endpoints, the page size is `limit`, the cursor is returned in `next_page`, and it is sent back as `page`.